A freelance developer, Amaru, wants to cap how many commands Claude Code can fire off in a short burst. The rate limiting example in the advanced reference of plugin-dev's hook-development skill (anthropics/claude-plugins-official) counts commands per minute in a hook, a script run on a Claude Code event. It keeps two lines in the file `/tmp/hook-rate-$$`: the current minute, from `date +%Y%m%d%H%M`, and a count.

```bash
rate_file="/tmp/hook-rate-$$"
current_minute=$(date +%Y%m%d%H%M)

if [ -f "$rate_file" ]; then
  last_minute=$(head -1 "$rate_file")
  count=$(tail -1 "$rate_file")

  if [ "$current_minute" = "$last_minute" ]; then
    if [ "$count" -gt 10 ]; then
      echo '{"decision": "deny", "reason": "Rate limit exceeded"}' >&2
      exit 2
    fi
    count=$((count + 1))
  else
    count=1
  fi
else
  count=1
fi

echo "$current_minute" > "$rate_file"
echo "$count" >> "$rate_file"

exit 0
```

When the minute changes, the count resets to 1. When the stored count within the same minute is greater than 10, the hook writes the deny decision with the reason "Rate limit exceeded" to stderr and exits 2.